**Worked example: recording where Claude Code keeps each transcript**

Claude Code logs everything to transcript files, so tool calls and responses are visible without any setup. The goal in this example is a running list of those files, built with a hook, which is a command Claude Code executes automatically on an event.

*Where the path comes from.* Every hook receives JSON on stdin containing session information and event-specific data. One common field is `transcript_path`, which points to a JSONL file holding the full session history. It arrives alongside `session_id`, `cwd`, `permission_mode` and `hook_event_name`; tool-related hooks additionally receive `tool_name` and `tool_input`.

*Which event to use.* SessionStart fires when a session starts or resumes, so it can note the location of each transcript.

```json
{
  "hooks": {
    "SessionStart": [
      {
        "hooks": [
          {
            "type": "command",
            "command": "jq -r '\"Session: \" + .transcript_path' >> ~/.claude/sessions.log"
          }
        ]
      }
    ]
  }
}
```

*What the command does.* The `jq` tool reads the JSON from stdin, extracts `.transcript_path`, prefixes it with `Session: `, and the shell appends the line to `~/.claude/sessions.log`. A path from that log can then be followed in real time with `tail -f /path/to/transcript.jsonl | jq`.

*Other information a script can use.* Stdin is not the only input. Hooks can read environment variables, among them `CLAUDE_PROJECT_DIR` for the project root path, `CLAUDE_CODE_REMOTE`, which is true for web environments, and `CLAUDE_ENV_FILE`, which lets SessionStart hooks persist variables. Standard environment variables from the user's shell are available as well.